**I'm moving a Claude-on-Bedrock function from Node to Vercel Edge Runtime. I figured AWS credentials get picked up automatically everywhere. Is that wrong?**

That holds only where the default AWS credential provider chain is available, and in non-Node environments such as Vercel Edge Runtime it isn't. Vercel Edge Runtime is still a supported runtime for the Anthropic SDK for AWS Bedrock (`@anthropic-ai/bedrock-sdk`, for TypeScript and JavaScript). In its place, you can give the `AnthropicBedrock` client a custom credential resolver through the `providerChainResolver` option:

```js
import { AnthropicBedrock } from '@anthropic-ai/bedrock-sdk';

const customCredentialProvider = async () => {
  return {
    accessKeyId: 'your-aws-access-key-id',
    secretAccessKey: 'your-aws-secret-access-key',
  };
};

const client = new AnthropicBedrock({
  awsRegion: 'us-east-1',
  providerChainResolver: async () => {
    return customCredentialProvider;
  },
});
```

An optional `sessionToken` can join the returned object when the credentials are temporary.